**Recording MCP connector traffic with a disposable token**

Use a test-scoped credential, and rotate it when finished, whenever you record Claude API request bodies that connect to an MCP server. Preserved thinking, on models such as Claude Sonnet 5.5, validates replayed `thinking` blocks against the earlier conversation and its tools, including the tools the MCP connector supplies. A replay of the recording consequently sends the server's credential just as the application originally did. Unlike the API key header, which is left out of captures, this credential sits in the body as `authorization_token`.